# Briefing for Skill Authors: Using the Shared Voice Profile

**What it is.** Anthropic's knowledge-work-plugins repository contains the Small Business plugin, and inside it sits `small-business/shared/voice-profile.md`. The file holds the business owner's writing voice, which is learned once from genuine samples of their writing so that every skill composing text in their name can reuse it.

**How a skill links to it.** A SKILL.md refers to the file by relative path:

```
../../shared/voice-profile.md
```

**Which skills depend on it.** Eleven skills are listed as readers:

| Skill | What it writes in the owner's voice |
|---|---|
| `lead-triage` | Follow-up drafts |
| `outreach-composer` | Prospect outreach and follow-up sequences |
| `speed-to-lead` | Instant replies to inbound inquiries |
| `inbox-manager` | Email replies and drafts |
| `ticket-deflector` | Customer service replies |
| `review-reputation` | Public review responses and win-back offers |
| `social-content-engine` | Post captions and copy |
| `invoice-chase` | Overdue-invoice reminders |
| `inventory-planner` | Vendor emails and PO cover notes |
| `grant-rfp-writer` | Cover letters and application prose |
| `hiring-screener` | Candidate responses and rejections |

**What happens when the owner edits a draft.** The file states that "Every owner edit is a signal." When the owner changes something in a draft, Claude is instructed to ask what prompted the change and write it into the profile, with the aim that the same correction is never needed twice. The profile's Updated line grows by appending: new notes are added and earlier ones stay in place, so the reasoning behind each change remains visible.